**Running the browser use tool on AWS: bedrock-runtime compared with Claude Platform on AWS**

The browser use tool lets Claude navigate, read and act on webpages in a browser that your application runs. Two of the AWS routes that offer it through the Messages API are Amazon Bedrock (bedrock-runtime) and Claude Platform on AWS. Their model lists are nearly identical, so the choice matters mainly when you want a Claude Mythos model.

| Family | Amazon Bedrock (bedrock-runtime) | Claude Platform on AWS |
| --- | --- | --- |
| Claude Fable | 5.2, 5.1, 5 | 5.2, 5.1, 5 |
| Claude Mythos | 5.2, 5.1 | none |
| Claude Opus | 5.6, 5.5, 5, 4.8 | 5.6, 5.5, 5, 4.8 |
| Claude Sonnet | 5.6, 5.5, 5 | 5.6, 5.5, 5 |
| Claude Haiku | 5.5 | 5.5 |

Use the table this way:

- **You want Claude Mythos 5.2 or Claude Mythos 5.1.** Of these two routes, only Amazon Bedrock (bedrock-runtime) lists them for browser use. Claude Platform on AWS has no Mythos model for this tool.
- **You want Claude Mythos 5.** Neither route lists it. On bedrock-runtime the two later Mythos versions appear, but the original Claude Mythos 5 does not, so support for one Mythos version says nothing about another.
- **You want a Fable, Opus, Sonnet or Haiku model from the table.** Either route works, since both list the same eleven models in those families.

In total, bedrock-runtime lists thirteen models for browser use and Claude Platform on AWS lists eleven. The two extra entries are Claude Mythos 5.2 and Claude Mythos 5.1.